**Streaming a Bedrock session's events in Go: one return value**

To receive a session's events as a stream in the beta Bedrock namespace of anthropic-sdk-go, assign the call's result to a single variable. The usual `value, err :=` form doesn't fit, because the only thing returned is an `*ssestream.Stream` of `anthropic.BetaManagedAgentsStreamBedrockSessionEventsUnion`. The request is GET /v1/sessions/{session_id}/events/stream, and the method that makes it is `client.Beta.Bedrock.Sessions.Events.StreamEvents`.

```go
var params anthropic.BetaBedrockSessionEventStreamParams
stream := client.Beta.Bedrock.Sessions.Events.StreamEvents(ctx, sessionID, params)
```